**"This workspace isn't set up for Claude Tag yet"**

"This workspace isn't set up for Claude Tag yet" is a reply Claude gives in Slack to a mention or a direct message. It means the Slack workspace hasn't been paired, or linked, with a Claude organization on a Team or Enterprise plan. The fix is to run the pairing flow, in which a Slack workspace admin runs `@Claude connect`. If the pairing worked, a mention of `@Claude` in that workspace gets a reply.